Retrieving the Zoom Product Catalog for a Zoom Partner takes a POST request rather than a GET: `POST /commerce/catalog`, operation ID `getOffers`. Details for a single Zoom product or offer come from `GET /commerce/catalog/{offerId}` (`getOfferDetail`), and the pricebook arrives as a downloadable file from `GET /commerce/pricebooks` (`downloadPricebook`). The Zoom plugin in anthropics/knowledge-work-plugins lists these under the Zoom Commerce API's Product Catalog tag.